Which comes first on a reconnect, opening the stream or listing the history? For Claude Managed Agents in Go, the stream is opened first, even though its events are read last. The purpose is buffering: live events collect on the open stream while the code works through past events, and duplicates are removed afterwards by event ID. The opening call is `client.Beta.Sessions.Events.StreamEvents` with empty `anthropic.BetaSessionEventStreamParams{}`, paired with a deferred close.

```go
stream := client.Beta.Sessions.Events.StreamEvents(ctx, session.ID, anthropic.BetaSessionEventStreamParams{})
defer stream.Close()
```